When malformed input, such as an absent field or a value of the wrong type, reaches a tool's `run` function under the Claude TypeScript SDK's beta tool runner, look at which helper defined the tool. Zod-based tools made with `betaZodTool` get a schema check from the runner ahead of `run`. JSON-Schema tools get no runtime check, so for a tool built with `betaTool()` the developer writes the input validation in the body of `run`.